**Why can't I restart my paused agent in self-hosted Claude Managed Agents?**

Suppose you open an agent in the console of your self-hosted Claude Managed Agents server, find it paused, and can't bring it back. If the pause came from risk detection (the feature that checks sessions and can pause agents automatically) or from an administrator, you lack the permission unless you are an administrator yourself. The fix is to ask someone who is, because lifting either kind of pause is reserved for administrators.